An admin whose organization is on the Claude Team plan or the Claude Enterprise plan, and who wants data about how Claude is being used, can look to the analytics offered for those two plans. The feature is called usage analytics. Its Help Center article is one of the admin references that Claude Academy links for people setting up and governing Claude.